Wanting to keep his catalog tidy, a build engineer called Lars moved a plugin's event handlers into a separate file and pointed to it from the plugin's listing in his Claude Code marketplace. Now Claude Code reports an error for the plugin that includes `not yet supported in a marketplace entry`.

In `marketplace.json`, an entry's `hooks` field has to be an inline object that maps hook event names to matcher arrays. A file path there triggers this kind of error, and so does an array. Lars can write the definitions directly into the entry, with each event name as a key and its matcher array as the value. If he prefers to keep them in files, he removes `hooks` from the entry and puts the file-based hooks in the plugin's own `hooks/hooks.json` or `plugin.json`.